Anika, a solutions engineer, has been pulled into a customer call that starts this afternoon. She has never worked on the account, and her plan is to read the record in the customer relationship management (CRM) system and then skim weeks of team chat.

A brief from Claude Tag covers both. Claude Tag is Claude added to a channel as @Claude. With the CRM connected to the channel, it can combine the CRM record with what the team has said in that channel into one brief. Anika asks: "@Claude brief me on this customer before my call today." Claude Tag posts the brief in a thread, where she can ask follow-up questions, for instance about an open item that she doesn't recognize.